An organization whose provider is Claude Platform on AWS or Claude Models on Google Cloud (Anthropic managed) doesn't meet the requirements for administering Claude Code centrally through developer sign-in. A different provider has to be saved on the **Connection** page, found under **Organization settings > Desktop 3P**. The person doing the setup needs the Owner or Primary Owner role, and each developer needs membership in the organization, like its Claude Desktop users. These conditions come before managing Claude Code in the terminal and VS Code from the Enterprise Admin Console.